An associate general counsel at a retail chain has spent years getting executives used to one way of ranking deal problems. He wants future findings written in that style, with his labels and his level of detail.

The M&A module of the cold-start interview in the corporate-legal plugin, part of Anthropic's claude-for-legal repository, asks for two seed documents. One is the standard diligence request list, the one used on the buy side or expected on the sell side. The other is one prior deal's issues memo, which must come from "a closed deal, nothing live."

These documents feed the /diligence-issue-extraction skill, which reuses his section structure, severity scheme and finding template on every future deal. The interview puts the aim this way: "Your categories, your format, your standards — not a generic template."